A ticketing marketplace has a year of signed snapshots of its Access Transparency history in cold storage. Anthropic has since changed the key that signs new ones, and a developer asks whether the old snapshots are now worthless.

They remain usable. The snapshots are checkpoints from the transparency log (beta), signed statements that commit to all entries up to that point. After a planned signing key rotation, earlier keys stay listed in the verifier key set, so archived checkpoints keep verifying.

One flag changes in `axt-verify`, Anthropic's open-source verifier. `--from FILE` makes the log prove that it extends an archived checkpoint, and it fails when the file's signature does not verify under the ECDSA key built into the installed release. For an archive signed by a key that has since rotated out, pass the file with `--from-trusted` instead of `--from`. The file's origin must still be the marketplace's own.